A reader browsing Anthropic's skills repository on GitHub will find the complete GNU General Public License, version 3, dated 29 June 2007. The license is there because of FFmpeg 7.0.2, a third-party component under that license that may be contained in portions of the product. The FFmpeg entry and the license text both sit in THIRD_PARTY_NOTICES.md, the attribution file of anthropics/skills.